**Staging never saw "The block is bound to a different conversation", yet production gets it on long-running Claude agents. What did our tests miss?**

Check whether your test sessions contain only plain turns. The Claude API's prefix check fails a thinking block when something before it changed, and plain back-and-forth turns don't reach the code that makes such changes. Add sessions that:

- compact the history
- add tools late
- change instructions
- switch models
- resume a conversation

Run them through your own code on a model with preserved thinking, such as `claude-opus-5-6`. Send the beta header `thinking-binding-controls-2026-08-01` and set `thinking.block_binding.prefix_mismatch_behavior` to `"error"` on every request, so an edit in those sessions surfaces as the 400 error.